**I found SEP-1686 on MCP tasks. Can I build against it as the current way tasks work?**

Treat it as history. SEP-1686 (Tasks), a Model Context Protocol enhancement proposal created on 2025-10-20, has reached Final status and is kept as a record of the experimental tasks feature that shipped in the `2025-11-25` specification. Protocol changes made after it was finalized do not appear in it, so the current MCP specification and its changelog hold the authoritative requirements. Tasks have also been relocating: the draft specification takes them out of the core protocol and places them in an extension named `io.modelcontextprotocol/tasks`, described in SEP-2663. Read SEP-1686 to understand the design as it was accepted, and check the current specification before writing code.